**KEV, EPSS and OpenSSF Scorecard compared**

Anthropic's post "Preparing your security program for AI-accelerated offense" recommends three outside resources, and each answers a different question.

| Resource | What it provides | Anthropic's advice |
|---|---|---|
| CISA Known Exploited Vulnerabilities (KEV) catalog | Vulnerabilities confirmed to be under active exploitation | Patch all of them immediately; network-reachable ones are an emergency |
| Exploit Prediction Scoring System (EPSS) | A probability, updated daily, that a given CVE will be exploited in the next 30 days | After the KEV list, patch everything above a chosen threshold |
| OpenSSF Scorecard | An automatic score for every dependency | Use it when checking the security of open-source dependencies |

KEV records exploitation that has been confirmed, while EPSS estimates exploitation that may come. Both concern individual vulnerabilities, and Anthropic says that applying them in that order helps turn thousands of open CVEs (a CVE is a Common Vulnerability and Exposure) into a manageable queue.

OpenSSF Scorecard looks at dependencies instead. Its signals include branch protection, fuzzing coverage, signed releases and maintainer activity, and it helps identify unmaintained packages. Anthropic gives two reasons for this check: most software supply chains are mostly open source, and most open-source projects have no service-level agreement or commitment to maintain a high level of security.

All three can reach a team through continuous integration (CI). Scorecard runs in CI. For container images and dependency manifests, Anthropic notes that several open-source scanners run as a single CI step and annotate CVEs with KEV and EPSS data, so prioritization is built in.